Parking-garage kiosks answer drivers' questions using a fixed set of instructions about 600 tokens long. The developer wants those instructions reused between requests without padding them out.

Prompt caching on the Claude API stores a prefix only when it reaches the model's minimum length, and the lowest minimum is 512 tokens. It applies to the newest models:

- Claude Opus 5, Claude Opus 5.5, Claude Opus 5.6
- Claude Fable 5, Claude Fable 5.1, Claude Fable 5.2
- Claude Mythos 5, Claude Mythos 5.1, Claude Mythos 5.2
- Claude Sonnet 5.5, Claude Sonnet 5.6
- Claude Haiku 5.5

Check the prompt caching docs before relying on these models' values. On any of them, 600 tokens clears the bar, so `"cache_control": {"type": "ephemeral"}` on the last system text block creates an entry. Claude Sonnet 5 is outside this group with a 1024-token minimum, where the same marker would silently do nothing.